**Starting Claude Code from an alert or a deploy pipeline**

An alerting system, a deploy pipeline or an internal tool can launch Claude Code work in the cloud, provided it can send an authenticated HTTP request. It POSTs to an endpoint dedicated to one cloud scheduled task and presents that task's token in a header (the value here is a placeholder):

```text
Authorization: Bearer sk-ant-oat01-xxxxx
```

The call begins a fresh session, and the response includes that session's URL. The feature that provides the endpoint is the API trigger. Cloud scheduled tasks, formerly routines, are in research preview.